# Raw Recording as a Switch Plus Subscriptions

In Zoom's Meeting SDK, the name `StartRawRecording()` can mislead. According to the Meeting SDK Bot (Linux) guide in the partner-built Zoom plugin (anthropics/knowledge-work-plugins repository), calling it produces no file. It enables access to a meeting's raw audio and video data streams, and the developer is responsible for persisting whatever arrives.

The guide therefore asks bots to handle the recording lifecycle explicitly, treating raw recording as "a capability switch plus media subscriptions." Its sample `RecordingSession` class wraps both parts in `start()` and `stop()` methods.

The first half of `start()` operates the switch. It throws `recording_controller_unavailable` when no recording controller is returned, `raw_recording_not_permitted` when the permission check fails, and `start_raw_recording_failed` when the start call fails. The second half creates the subscriptions:

```cpp
audioHelper = GetAudioRawdataHelper();
audioHelper->subscribe(&audioDelegate, true);

createRenderer(&videoRenderer, &videoDelegate);
videoRenderer->setRawDataResolution(ZoomSDKResolution_720P);
videoRenderer->subscribe(activeUserId, RAW_DATA_TYPE_VIDEO);
```

In this code `audioHelper` points to an `IZoomSDKAudioRawDataHelper` and `videoRenderer` points to an `IZoomSDKRenderer`. The renderer's resolution is set before it subscribes to video.

Storage and processing come next, and the guide names three typical outputs. Audio arrives as PCM and can be passed to a WAV/FLAC encoder or into a streaming transcription pipeline. Video arrives as YUV420 and can be transcoded to MP4 with FFmpeg or analyzed frame by frame in a computer-vision (CV) pipeline. A mixed bot pipeline does the raw capture first and defers post-processing until the bot has left the meeting.